**Q: If I set up a `SessionStore` for my Claude Agent SDK deployment, am I covered for everything when a container moves to another host?**

Only partly. A `SessionStore` adapter is how you persist session transcripts across hosts, and transcripts are just one of the three kinds of state the Agent SDK keeps on local disk by default.

The other two, `CLAUDE.md` memory files and working-directory artifacts, need a storage strategy of their own. A mounted volume is one option, and syncing to an object store is another. Without something like that, those files disappear on a container restart, a scale-down, or a move to a different node, even though the transcripts were saved.